The airport kiosk software that answers gate and baggage questions was written with a shortcut: take the first piece of the model's reply and put it on the screen. That held up on Claude Haiku 4.5, and the developer is now reviewing the code before pointing it at Claude Haiku 5.5.

The shortcut has to go. A Messages API response is made of content blocks, each labeled with a `type` field, and code calling Claude Haiku 5.5 should not treat the first block as the answer. The change is tied to thinking: Claude Haiku 5.5 runs with adaptive thinking even when a request leaves out the `thinking` parameter.

The developer rewrites the display step to go through the blocks and select the ones it needs by `type`, ignoring position. This applies whichever earlier Haiku model the code started on.